`config.type` on a Claude Managed Agents environment takes one of two values, `"cloud"` or `"self_hosted"`. With `"cloud"`, the container runs on Anthropic's infrastructure. With `"self_hosted"`, tool execution moves to infrastructure that you operate. The container is the agent's workspace for a session, the place where bash commands, file operations and code execute. The agent loop is a separate piece that runs on Anthropic's orchestration layer.